**What happens if a client scope's Scope tab is left empty?**

*Found one like that in our Keycloak realm for self-hosted Claude Managed Agents.*

Every agent gets that scope, so fix it. Each scope of the MCP server needs three pieces in Keycloak:

1. A realm role that contains no other role, isn't among the default roles and belongs to no group.
2. A client scope that carries the MCP scope's name, with that role assigned on its **Scope** tab.
3. The client scope attached as optional to the deployment's client, the one that represents your Managed Agents deployment.

You're missing the assignment in the second piece, and perhaps the role itself. Once it's in place, give the role only to the users of agents that have the scope, and repeat the role removal test, as after any change to roles.